**Why an overridden model runs at default effort in a Managed Agents session**

Suppose an agent in the Claude Managed Agents beta has an effort level configured, and a session replaces the agent's model for its own run. That session does not inherit the agent's effort setting. With the request below, the session uses the default effort level of `claude-opus-5-6`, because the override names no effort:

```json
{
  "agent": {
    "type": "agent_with_overrides",
    "id": "agent_abc123",
    "model": { "id": "claude-opus-5-6" }
  },
  "environment_id": "env_abc123"
}
```

To keep or choose a level, state it again as `effort` within the `model` object of `agent_with_overrides`, where it takes effect.